**Q: We're going to end up with several Pigment applications, and honestly we can't agree on what should live where. Is there a part of the Pigment plugin for Claude that helps us think through the layout?**

The skill for that is architecting-multi-application-solutions, which is included in the Pigment plugin listed in the Claude marketplace. It is classed as a planning skill, and its description gives three situations for using it. The first is deciding how to split work across Pigment applications, which is your situation. The second is designing Hub-and-spoke data flows. The third is planning Test & Deploy across environments. The plugin works through natural language, so you can describe the question in ordinary words.